The rate limit of the Update Plugin endpoint (`POST /v1/organizations/plugins/{plugin_id}`) is 60 requests per minute per organization. The allowance is not reserved for this endpoint: it is shared by all Plugins API requests that create, change, or delete something. Update Plugin changes and pins the served version of an organization-owned Plugin, and the Plugins API that contains it is available to Claude Enterprise organizations only.